The `user.*` attributes in Claude Code's OpenTelemetry data, such as `user.account_uuid` and `user.account_id`, might not identify the person who tagged Claude in a Claude Tag channel session. In those sessions, Claude works as the organization's shared identity. Reports built on these attributes shouldn't treat them as a record of who made the request in the channel.